**Q: What response times and test results does a top-tier MCP SDK commit to?**

A Tier 1 (Fully Supported) Model Context Protocol (MCP) SDK has four commitments here:

- **Conformance:** a 100% pass rate on the applicable required conformance tests.
- **New protocol features:** implemented before the new spec version is released, on a timeline agreed per release according to how complex the features are.
- **Issue triage:** within 2 business days. Triage means labeling the issue and deciding whether it is valid, which is not the same as fixing it.
- **Critical bugs:** resolved within 7 days, where a critical bug is an issue labeled `P0`.